Overnight, a stock-photo agency has the Claude API write search keywords from thousands of short captions, one caption per request. Editors need the results by morning, and the job keeps overrunning.

For a job whose finish time matters, one option is packing: placing several items in a single request, where the task allows it. The captions are independent, so the developer can send a group of them together and ask for keywords for each. Running those requests concurrently shortens the job further, until rate limits bound it.

Packing changes what the model reads, since each caption now sits beside others. Quality therefore has to be checked per item on an eval, the agency's set of captions with known good keywords. A comparison of packed and unpacked results shows whether each caption still gets the right ones.